How is Anthropic's C# SDK for Claude Platform packaged, and where does the Rust SDK list its method signatures? For C#, the answer is NuGet: the SDK comes as a NuGet package. A Rust developer who needs the exact signature of a method should open the `anthropic-sdk-rust` repository on GitHub and read the file named `api.md`.